A C# service at a furniture factory turns machine maintenance logs into short summaries with Claude. Its developer upgraded the main Anthropic package, the install finished cleanly, and then the service failed while running. The project also references `Anthropic.Foundry`, still at its old release.

A clean install proves little here. Version 13.0.0 of the C# `Anthropic` package is the first to use Claude API version `2026-10-21`, and six related packages have a matching 1.0.0 release that needs it: `Anthropic.Bedrock`, `Anthropic.Vertex`, `Anthropic.Foundry`, `Anthropic.Aws`, `Anthropic.GoogleCloud`, and `Anthropic.Mcp`. An earlier version of any of them still installs next to `Anthropic` 13.0.0, but it can fail when it runs.

The factory's developer should move `Anthropic.Foundry` to 1.0.0 so that it pairs with `Anthropic` 13.0.0. Any C# project migrating to `2026-10-21` should upgrade whichever of the six it uses in the same change as the main package, then test before release.